Of the predefined IAM roles, only `roles/claude.admin` opens the Claude Console, so developers holding `roles/claude.user` may depend on someone else for a value shown there. The person completing setup of Claude Models on Google Cloud (Anthropic managed) should copy that value while in the console and share it with the team, because nobody who calls the product can do without it. The value is the workspace ID.